An embedding is a multi-dimensional score that a language model such as Claude assigns to each token, a token being a chunk of text with a numerical ID. The score makes the token a point in space, and tokens with similar meanings land near each other. "Cat" and "kitten" end up nearby even if their IDs are far apart in the vocabulary.